**Odd one: in my Claude Managed Agents session I see a result for a custom tool call that my client never sent. My tool was still running. What should I do?**

That result means the server closed the call before your client answered it, which can happen at an interrupt, for example. On the beta session event stream, it shows up as a result for the id of the custom tool use event (`BetaManagedAgentsAgentCustomToolUseEvent`), on the thread that made the call.

The call is over at that point. If you haven't started the tool, don't start it. If it is running, stop it. Send nothing more for that id, including a late `user.custom_tool_result`. This can happen whether or not the original event carried the `evaluated_permission` field.